**`marketplace.name` on `claude_code.cost.usage`**

`marketplace.name` is an attribute on Claude Code's OpenTelemetry cost counter, `claude_code.cost.usage`, that names the marketplace the owning plugin was installed from. Claude Code emits it only for official-marketplace plugins and leaves it absent otherwise. Setting `OTEL_LOG_TOOL_DETAILS=1`, which reveals real names in attributes such as `plugin.name`, does not extend `marketplace.name` to other plugins.